**My function builds Claude model IDs from a name, a major number and a minor number. What should it do for Claude Sonnet 5, which has no minor number?**

Have it skip that segment entirely. The dateless format, used on the Claude API for the 4.6 generation and later, is `claude-{name}-{major}[-{minor}]`, and major-version releases omit the bracketed part. Use these as test cases:

```text
Claude Sonnet 5    claude-sonnet-5
Claude Opus 5      claude-opus-5
Claude Sonnet 4.6  claude-sonnet-4-6
Claude Opus 4.6    claude-opus-4-6
Claude Opus 4.7    claude-opus-4-7
Claude Opus 4.8    claude-opus-4-8
```

The first two end at the major number, while the other four add a hyphen and the minor number. Your function will need a separate path for models before the 4.6 generation, whose IDs also include a snapshot date.